An electric-vehicle charging network wants one small Python module that its support tooling can import to adjust Claude in Slack. The developer has to know which methods to wrap.

The Claude Tag API, a beta for Claude Enterprise organizations, covers this. In the Python SDK its Slack operations sit under `client.beta.organization.claude_tag`: `slack_channels.list` finds channels, `slack_channels.update` changes one channel, and `slack_workspaces.update` changes a workspace. Each update method takes the object's ID first (`slch_` for a channel, `slws_` for a workspace), then a `settings` dictionary with keys such as `enabled`, `instructions` or `guest_policy`.

```python
import anthropic

client = anthropic.Anthropic()
tag = client.beta.organization.claude_tag

def change_channel(channel_id, settings):
    return tag.slack_channels.update(channel_id, settings=settings)

def change_workspace(workspace_id, settings):
    return tag.slack_workspaces.update(workspace_id, settings=settings)

change_channel("slch_011CZkZmRt4vNq8sHbYw2KdX", {"enabled": False})
```

The client needs an Enterprise Admin API key in `ANTHROPIC_API_KEY`.